Dev asked Claude for "some AWS test tasks" and got sprawling projects in an unusable format. The Claude Academy course "Claude with Google Cloud's Vertex AI" shows a tighter request inside its Python `generate_dataset()` function, which asks Claude for an evaluation dataset (inputs for testing a prompt):

````python
def generate_dataset():
    prompt = """
    Generate an evaluation dataset for a prompt evaluation. The dataset will be used to evaluate prompts 
    that generate Python, JSON, or Regex specifically for AWS-related tasks. Generate an array of objects, 
    each representing task that requires Python, JSON, or a Regex to complete.
    
    Example output:
    ```json
    [
        {
            "task": "Description of task",
        },
        ...additional
    ]
    ```
    
    * Focus on tasks that can be solved by writing a single Python function, a single JSON object, or a single regex
    * Focus on tasks that do not require writing much code
    
    Please generate 3 objects.
    """
````

This prompt states the dataset's purpose, shows the output shape, limits tasks to one function, object or regex with little code, and fixes the count at 3.